**New to this: can I skip re-reading posture when no admin has edited anything?**

*I thought I'd save calls by requesting Security posture results from the Compliance API only after someone changes a setting.*

That approach would miss real changes. Each call to `GET /v1/compliance/organizations/{organization_id}/security_posture` evaluates the organization's security controls afresh, and a result can differ from the previous call even though no setting was changed. Two examples: an end date comes, or Anthropic changes a recommended value for a control. Neither involves an admin editing a setting, so an edit-triggered job wouldn't run for them. Read the endpoint on a schedule too, and when two responses differ, don't assume that someone in your organization caused it.